Marisol has a list of notes she wants Claude Code to remember. Some describe how her company's app is tested and linted, which every colleague needs. Others are purely her own tastes, which she would rather not impose on the team. Putting everything in one place feels wrong.

Claude Code sorts this out with a hierarchy of memory files, organized by who each file is for. Both are named CLAUDE.md. The project-level CLAUDE.md lives in the project's root directory and is shared with the team, so the test and lint commands go there. The user-level CLAUDE.md lives in Marisol's configuration folder, is for her alone and applies across all her projects, so her personal preferences go there. She splits her list in two by asking whether each note is for the team or only for her.